When most Claude API tasks finish promptly and a handful take far longer, start by learning why the slow ones are slow. If they stall, look at retry settings, leave headroom under rate limits, and keep compaction off the path where the user waits. If they simply do long work, apply limits and signals. If timing varies, the matching lever is the hedged request, a second attempt for a task that hits a deadline.